Last autumn, the owner of a small agronomy consultancy on a Team plan turned off the standalone app's setting "Allow members to access Claude Science work previously saved on their computer." He is about to enable Claude Science in Claude and expects that earlier decision to keep old projects out of the company account.

It holds only until he first goes through **Set up**. In Team organizations, **Allow members to add previous Claude Science app work** is on unless the admin turned off that app setting. Either way, it starts on during the first pass through **Set up**, so he has to turn it off there if he doesn't want it.

This default covers Team organizations without HIPAA or FERPA compliance, customer-managed encryption keys (CMEK), zero data retention for Claude Code, or a data and compliance configuration that isn't supported yet.